**Troubleshooting `output_format` errors in the `anthropic` Python SDK 1.x**

**Symptom.** After an upgrade from 0.x, a structured-output call that passes a JSON schema as `output_format={...}` fails or is flagged by the type checker.

**Cause.** Two changes are involved. On `beta.messages.create()`, on `beta.messages.count_tokens()` and in batch params, the `output_format` parameter no longer exists. The helpers `messages.stream()`, `messages.count_tokens()` and `beta.messages.stream()` still have it, but a dict, which they once accepted, now produces a `TypeError`.

**Diagnosis.** Look at the value. A dict literal or TypedDict such as `{"type": "json_schema", ...}` must migrate. A class name, such as a Pydantic model, stays as it is when given to the `parse()`, `stream()` or `tool_runner()` helpers or to the non-beta `messages.count_tokens()`. A type is the only form those helpers still take.

**Fix.** Put the dict under the `format` key of `output_config`. In this example `Order` is a Pydantic model:

```python
# Before
client.beta.messages.create(..., output_format={"type": "json_schema", "schema": Order.model_json_schema()})

# After
client.beta.messages.create(..., output_config={"format": {"type": "json_schema", "schema": Order.model_json_schema()}})
```

If the call already passes `output_config`, for instance with `effort`, add `format` to that same dict.

**A trap with token counting.** Switching to a class does not repair `beta.messages.count_tokens()`. The beta method only ever took the dict form and has no `output_format` at all in 1.x, so its schema belongs in `output_config={"format": {...}}`.